**I gave `/claude-api latency-optimize` fifty dollars to work with. I assumed that meant it could make each task pricier to gain speed. Wrong?**

Yes, those are two separate amounts. The fifty dollars is a budget for measuring: it pays for the Claude API calls that time candidate changes. A cost limit per task is what you accept paying for each completed task once a change is in place. Naming the first does not set the second. Unless you name a per-task limit or say that you want speed at any price, the limit is no extra cost. If you would accept more expensive tasks in return for a shorter wait, state that limit in the request along with the measuring budget.